**Get Bundle Plugins**

Get Bundle Plugins returns everything in a Claude Tag Bundle's plugin list, without pagination. The response gives no indication of whether a plugin loads. It can include plugins hidden from members after they were added, entries stored through claude.ai that aren't plugin IDs, and plugins that stopped loading because they were deleted, withheld by content scanning, or hidden with their marketplace. You can send any of these entries back unchanged. The endpoint belongs to the beta Claude Tag API, available only to Claude Enterprise organizations.